# Comparison: refunds on Claude for iOS and Claude for Android

Subscriptions bought in the two Claude mobile apps follow different refund routes.

| | Claude for iOS | Claude for Android |
|---|---|---|
| Where the request goes | Apple, at reportaproblem.apple.com | The Claude Support team |
| What identifies you | The Apple Account used for the purchase | For an inactive subscription, the Google Play account email or the GPA order number |

**On iOS,** the request is a form on Apple's site. After signing in at reportaproblem.apple.com with the purchasing Apple Account, tap or click "I'd like to," choose "Request a refund," select a reason, and click "Next." Then pick the Claude subscription and click "Submit." Apple reviews the request, grants refunds at its discretion, and notifies you of the decision. The same site shows the request's status whenever you come back. Submitting the form doesn't cancel the subscription, so cancel separately to avoid future charges.

**On Android,** the process depends on the subscription's state. With an active subscription, the Claude Support team checks eligibility before helping with a refund, and it asks for any relevant details upfront. With an inactive subscription, the team needs the email address associated with the Google Play account or the GPA order number to review the charge and refund eligibility. The GPA order number is printed on the Google Play receipt and follows the pattern GPA.xxxx-xxxx-xxxx-xxxxx.